**"Eligible" with an asterisk?**

*Someone told me that the Claude memory tool is ZDR eligible with no conditions, and that being eligible means my saved memories get wiped for me. Is either part right?*

Both parts need correcting. The memory tool is eligible for ZDR (zero data retention), but with a limit: restrictions apply to Covered Models. Find out whether the model you use is a Covered Model before treating the eligibility as unconditional.

The saved memories are a separate matter. Memory storage is client-side: Claude requests file operations, and your application runs them against infrastructure that you control. Retention of those files is therefore your decision, and how long a note under `/memories` survives depends on your storage and your handler.